Fatima's code-review helper in Claude Code keeps relearning her preferences whenever she switches repositories. She wants its lessons to follow her from project to project.

Her helper is a subagent, and subagents can keep user-scoped memory. She adds `memory: user` to its frontmatter:

```markdown
---
name: reviewer
description: Reviews code changes
memory: user
---
```

While auto memory is on, the subagent stores knowledge in `~/.claude/agent-memory/`, and that knowledge persists across all projects. When the subagent runs, the first 200 lines of its `MEMORY.md` index, capped at 25KB, load into its system prompt.

For notes that belong to a single repository, Fatima would use `memory: project` instead, which stores the subagent's memory in that project's `.claude/agent-memory/`.